**Briefing: what the Claude Security report spec asks a report to say, and to withhold**

`CLAUDE-SECURITY-RESULTS.md` is the human-readable output of a scan by the Claude Security plugin for Claude Code. Its spec, `report-spec.md`, addresses candor, attribution and one deliberate omission.

*Candor.* Hedging and padding are both ruled out. A genuine flaw is not toned down to spare the code, and a trivial issue is not enlarged to make the scan look thorough. "No findings" counts as a complete report; stating clearly what was covered and what was not is, in the spec's view, more valuable than a page of maybes.

*Concreteness.* The spec's invented SQL injection example marks the standard. It turns down "The code may be vulnerable to SQL injection. Consider using parameterized queries as a best practice." The version it accepts names the impact (any unauthenticated caller reads the whole `users` table), the place (`api/app.py:3` in `get_user`, CWE-89), the route from the query string into the SQL string, the reason `validate_name` fails to stop it (it checks length only) and an input, `' OR '1'='1`, that makes the WHERE clause tautological.

*Attribution.* Researchers, the agents that hunt for flaws, look through a vulnerability category, either one or all those their group kept. Voters on the verification panel look at reachability, impact or defenses. The report must never assign the panel's three lenses to the researchers.

*Omission.* Changes and commit scans give findings a "Link to the change" line. A finding tagged CWE-798, CWE-259, CWE-321 or CWE-671 in `cwe_id` or `other_cwe_ids` is a hard-coded credential and gets none, since the changed line is the secret itself; the JSONL and SARIF files withhold the link as well.